A comic-book translation tool logs `response.usage` for its Claude API calls, and the developer has sized three ideas from those logs as shares of the bill: 55%, 40% and 20%. Together they promise 115%, which is impossible.

The cause is overlap: several cost levers act on the same tokens. A Claude API cost review handles it in three moves:

1. Compute each savings ceiling unconditionally, as though it were the only change.
2. Rank the levers by those ceilings.
3. Deflate each ceiling by its overlap with the levers ranked above it.

The top lever keeps its 55%. If the second would delete a style guide that the first already counts as cached, that shared portion comes off the 40%. The third is reduced against both. After deflation the shortlist can never sum past the bill, and the figures remain planning numbers until validation measures them.